**Comparing a task list before and after an update**

Both the earlier and the current state of a task list appear in one result in the TypeScript Agent SDK: the `oldTodos` and `newTodos` arrays of `TodoWriteOutput`, returned by the `TodoWrite` tool. Each entry carries `content`, `activeForm` and a `status` limited to `"pending"`, `"in_progress"` and `"completed"`. The tool replaces the four Task tools under `CLAUDE_CODE_ENABLE_TASKS=0`. As of Claude Code v2.1.268 (SDK v0.3.268), only Claude Opus 4.7, Claude Sonnet 4.6, Claude Haiku 4.5 and earlier models have task-tracking tools without opting in.

```typescript
function completedCount(output: TodoWriteOutput): number {
  return output.newTodos.filter((t) => t.status === "completed").length;
}
```